Casting Claude Opus 5.6 as a real estate legal analyst takes one sentence in Anthropic's Python sublease summarization code, and that sentence stays out of the `messages` list. The list holds one entry, `{"role": "user", "content": prompt}`, in which the task instructions and the document travel together. The analyst role is passed to `client.messages.create()` through the `system` parameter:

```python
system="You are a legal analyst specializing in real estate law, known for highly accurate and detailed summaries of sublease agreements."
```